Each Anthropic profile, a named configuration read by the Claude SDK and the `ant` CLI, is split between `<config_dir>/configs/<profile>.json` and `<config_dir>/credentials/<profile>.json`, where `<config_dir>` is the SDK's configuration directory. The first is non-secret and safe to build into a container image. It holds `version`, `authentication`, `organization_id`, `workspace_id`, and `base_url`. The second is secret, is written by the SDK with mode `0600`, and holds `version`, the cached `access_token`, `expires_at`, and, for interactive sign-in, `refresh_token`.